**When the issuer URL is null in a compliance activity**

A credential that fails verification leaves no issuer URL in a Claude Compliance API activity record. This applies to identities asserted by an OIDC federation issuer that the customer registered, as opposed to identities asserted by the AWS account, Azure subscription or GCP project bound to the organization. The issuer's URL normally sits in the optional `issuer` field, so code reading `GET /v1/compliance/activities` should accept a null there. Such records show a `federated_actor` whose `provider` has type `oidc`:

```json
{
  "type": "federated_actor",
  "provider": {
    "type": "oidc",
    "issuer": null
  }
}
```